**Q: If Claude Tag now reads the whole Slack channel, I assume that eats into our spend limits faster. Right?**

Not according to Anthropic's announcement of August 13, 2026. Claude Tag, the product that adds Claude to a Slack channel, does hold more context after that update, and Anthropic acknowledged that holding more context increases Claude Tag's usage. However, it said the additional context does not count toward usage or spend limits on any plan. The cost statement was tied to the time of the announcement, with Anthropic writing, "This update comes at no additional cost today." The exemption applies specifically to the additional context that Claude Tag holds.